Henrik, a platform architect at a logistics firm, is merging the tools of many departments into one agent. His inventory stands at about 6,000 tools and is growing, and he needs to know where the ceiling is before he commits.

Tool search in the Claude Agent SDK is built for catalogs of hundreds or thousands of tools: it keeps definitions out of the context window, and the agent loads only those it finds through a search. The catalog can hold at most 10,000 tools, so Henrik's current set fits with about 4,000 to spare. He should also confirm that tool search is active in his setup. It is on by default, but on unsupported models and on Microsoft Foundry deployments hosted on Azure the SDK loads tool definitions upfront instead.